**I copied the release archive to a box with outbound traffic blocked. Isn't everything for self-hosted Claude Managed Agents already inside the archive?**

No. The archive alone isn't enough for the first start of the Docker Compose stack, because the first build downloads material from the network. It pulls from three places: Docker Hub, the Alpine package repositories, and GitHub releases. The Docker host must be able to reach all three when you first run the build-and-start command from the archive's `compose` directory:

```bash
docker compose up --build -d
```

Arrange that network access before the first start. Separately, the server uses your Claude API key to call the Claude API for model calls.